Creating the new key is step two of replacing a legacy workspace key on Claude Platform with a personal or service account key. Give the new key the same workspace as the old one for its scope, so that it works only there. The exception is an integration that needs more than one workspace; a key scoped to the organization works in several. When the replacement is a service account key, ask an organization admin to create it for you.